**Q: I pull the same kind of data over and over, sometimes for a long list of items. What does the Nimble plugin's Agent Builder offer for that?**

The Agent Builder skill in the Nimble plugin for Claude is meant for recurring data needs. With it you create, refine and publish extraction agents that can be reused. It begins by searching the existing agents first. While you work on an agent, it supports interactive testing with schema previews, so you can look at the structure of the extracted data as you refine it. For large-scale runs, which the plugin puts at 50+ items, it can generate batch scripts.